A quarterly tidy-up at a newspaper group turns up a credential nobody uses anymore. It was issued under Centralized Management and reads across every organization beneath the group's parent organization. The developer doing the tidy-up also needs a fresh one for a different tool, and she has been looking in one newsroom's claude.ai settings.

Keys that span all organizations under a parent organization have their own home. With Centralized Management, they are both created and deleted on admin.claude.com, on the API keys page under **Identity and access**:

https://admin.claude.com/api-keys

The claude.ai **API** settings page creates keys for a single organization only. Creating a cross-organization key requires that the parent organization be enrolled in Centralized Management and include a Claude Enterprise organization. The role needed depends on the key's scopes: a parent organization owner for Compliance API scopes, and a parent organization owner or admin for group scopes only.